Patent infringement work in Anthropic's claude-for-legal repository is split into two stages. A first-pass list of flags comes from the patent mode of `ip-legal:infringement-triage`. When that quick pass needs to become a complete element-by-element chart, the skill that does the next stage is `/claim-chart`, part of the `litigation-legal` plugin, which describes its own output as "the full chart that comes next."